Omar builds an internal tool that launches Claude Code. He saved a list of read exceptions in `~/.claude/settings.json`, using a relative path to a symlinked folder, and Claude still refuses to open it.

His list, `permissions.blockReadsExemptPaths` (Claude Code v2.1.315 or later), exempts paths from the `blockReadsOutsideWorkingDirectories` block, and it is a Host only key. Such keys take effect solely through the `--settings` flag, the Agent SDK's `settings` option, or the SDK's `applyFlagSettings()` method, so the saved file does nothing.

The value must be an array of absolute paths to local files or folders. For a symlink, Omar lists the link and its target as two entries. The key is unset by default. It has no effect when Claude Code runs with the `--restricted` flag, nor in a background session on v2.1.323 or later.